**A support ticket, with the agent's internal notes**

*The app in this illustrative ticket uses Claude Platform OAuth linked billing (beta), where a connection ties a customer's Claude organization to one of the app's user profiles.*

**Customer:** I tried to link our Claude organization and was told to contact you with the code `user_profile_already_linked`.

**Internal note 1.** The instruction came from `auth.claude.com`, which asks the person to contact the developer with this code when their organization is already connected through another of the app's profiles. Our redirect log agrees: `error_description` starts `This organization already has an active connection`.

**Internal note 2.** An organization can have only one connection to our app at a time, and the same limit applies to each of our profiles. The first words of the description point to the organization's side, but the error doesn't say which profile holds the connection. I searched platform.claude.com/customers/user-profiles and found an older profile for this customer showing **Linked**.

**Agent:** We found an earlier profile of yours that is linked. Anthropic doesn't show us which organization it's linked to. Can you confirm that it's yours?

**Customer:** Yes, a colleague set it up.

**Agent:** Then there are two options. We can bill you through the earlier profile, or we can unlink it and send you to approve again with the profile that was refused.

**Customer:** The earlier one is fine.

**Internal note 3.** Had none of this customer's profiles shown **Linked**, the person might have selected an organization belonging to another of our customers. The reply would then be to send them to approve again and ask them to check which organization they select.